**Decision guide: matching a scaling problem to a remedy**

An organization expanding AI beyond its pilots can match common difficulties to recommendations in Anthropic's Enterprise AI Transformation Guide.

**If AI training feels like a mandatory corporate exercise,** run a hackathon. The guide presents hackathons as experiential learning: teams compete to solve real business problems using AI, learning happens organically, and the result is enthusiasm that it says top-down mandates can never achieve.

**If the most engaged users need more depth,** give them technical training. The guide calls power users an organization's AI champions and says they deserve deep instruction covering advanced features, prompt engineering nuances and sophisticated troubleshooting.

**If functions are taking inconsistent approaches, or users have nowhere to turn for help,** create a center of excellence. This is a specialized team dedicated to sustaining and expanding AI capabilities. It develops cross-functional implementation best practices, supports and troubleshoots for users, and tests new use cases systematically.

**If leaders cannot tell how the company compares with its market,** benchmark AI maturity through industry groups, analyst reports or peer networks. According to the guide, learning that the organization is ahead of competitors in adoption velocity or return on investment per use case validates strategy and points to areas that need acceleration.

**If the metrics say little about users' experience,** add feedback loops for qualitative insight. The guide advises surveying users every quarter about what is working, what is frustrating and what capabilities they wish they had. Such findings indicate which patterns to double down on and which approaches need course correction before they grow into enterprise-wide problems.